**Q: Switched the computer-use-best-practices demo to Vertex and got a `ValueError` at startup. Why?**

Check which setting the error names. The README of this anthropics/claude-quickstarts demo describes the advisor tool (`enable_advisor_tool`) and server-side autocompaction (`enable_autocompaction`) as first-party-only beta features. Enabling either one with `provider != "anthropic"` raises a `ValueError` at startup that names the conflicting setting. To proceed, set that field to `False` or switch the provider back to `"anthropic"`. The advisor defaults to `false`, but autocompaction defaults to `true`, so autocompaction conflicts with Vertex or Bedrock unless you turn it off. The per-field environment variable does that:

```bash
CU_ENABLE_AUTOCOMPACTION=false python -m computer_use "..."
```